Before you enable the Enterprise Frontier Safeguards beta for a workspace, or attach a customer-managed key to one, expect a second change that can't be reversed. Access by Anthropic personnel to covered data starts being recorded, one workspace at a time. This holds on three surfaces: Claude Platform on AWS, Claude Models on Google Cloud (Anthropic managed), and Claude Platform itself. The recording feature, which stays on permanently once enabled, is called Access Transparency.